Where does the model go when the Claude API is reached through `IChatClient`, the interface from `Microsoft.Extensions.AI.Abstractions`? In the Anthropic C# SDK it is named at the start of the chain, as a string. With `using Anthropic;` and `using Microsoft.Extensions.AI;` in place and `client` being an `AnthropicClient`, the full statement is `IChatClient chatClient = client.AsIChatClient("claude-opus-5-6").AsBuilder().UseFunctionInvocation().Build();`. The method that receives the model ID is `AsIChatClient`.